**`~/.claude/settings.json` on a connected computer**

`~/.claude/settings.json` on your computer is where you add deny rules to limit what Claude does there when a Claude Code cloud session is connected through Claude Desktop. On macOS or Linux, add a second control by turning on the sandbox for shell commands. Windows differs, since commands there run without a sandbox. These limits matter because Claude can reach files outside the folder you allowed.